Claude's supported document and text formats, as listed on Anthropic's Claude product overview page, fall into eight types. They are Word documents (.docx, .doc), PDF files (.pdf), plain text (.txt), Markdown (.md), HTML (.html), JSON (.json), CSV (.csv) and TSV (.tsv). Anthropic groups these under the heading "Documents and text" and states that Claude can understand each of them.